Parameters of a user-defined Claude API tool are declared in JSON Schema. The schema has type `object`, each parameter appears as an entry in `properties`, and the mandatory ones are listed in an array called `required`. This whole object is placed under the key `input_schema`, next to the tool's `name` and `description`, which are also needed.

```json
{
  "name": "get_weather",
  "description": "Get current weather for a location",
  "input_schema": {
    "type": "object",
    "properties": {
      "location": {"type": "string", "description": "City and state, e.g., San Francisco, CA"},
      "unit": {"type": "string", "enum": ["celsius", "fahrenheit"], "description": "Temperature unit"}
    },
    "required": ["location"]
  }
}
```